`tab_id` is a field accepted by the inputs of the `hold_key`, `hover`, `javascript_exec` and `key` actions in the Claude Messages API browser toolset. In all four it is an optional string or null, and it names the tab to act on. When the field is omitted, the action defaults to the active tab.

```
tab_id: optional string or null
```